A freelance data consultant belongs to two client organizations on the same dataset and training service. She wants Claude to work on one client's project today, and she wonders whether she must first create a secret key and paste it somewhere.

With the Adaption plugin from the Claude marketplace, no API key is needed. She signs in with her Adaption account through OAuth, a standard way of authorizing one application to act through an account on another. She also chooses which organization Claude can access, so she picks the client whose project she is working on.

The plugin connects Claude to her Adaption account for preparing training data and fine-tuning models from a conversation. Once she is signed in, a request such as "List my Adaption datasets" is a simple way to begin.